**I'm new to Claude Managed Agents. A session has already spent more than I wanted. Can I drop its budget below that amount to shut off spending?**

That update will be refused. A session's budget cap, `max_list_cost`, must stay above the list cost the session has already consumed. If you call `sessions.update` with a cap at or below that amount, the API rejects it with a 400. The rule exists so an update can never wedge a session against its own spending history.

You can still lower the cap, as long as the new value is greater than what has been spent. For example, a session with a $5.00 cap that has consumed $1.83 could be lowered to `"200"` ($2.00, since amounts are in cents), but not to `"183"` or less. Budgets use the `managed-agents-2026-04-01` beta header, and the Python SDK needs `anthropic>=0.121.0`.